**Finding the sandbox field in Java, PHP, C# or Go**

Pointing a session at its sandbox takes one field when you create a Claude Managed Agents session on Amazon Bedrock, where the feature is in beta. Capitalization changes with the SDK language. Go and C# developers set `EnvironmentID`, PHP developers set `environmentID` with both letters of "ID" capitalized, and Java developers set `environmentId` with a lowercase "d". All of these carry the ARN (Amazon Resource Name) of the sandbox that runs the tools, and all are spellings of `environment_id`.